New students at a law school clinic need to learn procedures and try the tools before a real client is on the line. One plugin in Anthropic's anthropics/claude-for-legal repository addresses this by turning the handbook, filing guides and local rules that the professor uploaded at setup (the cold-start step) into an interactive lesson with practice exercises. That plugin is legal-clinic, also called "Claude for Law School Clinics," and the skill that does the semester onboarding is named `ramp`.